File format, sheet layout and required contents can all be written as things an agent's deliverable is scored on. For a DCF model, that might mean all figures in one .xlsx file with clearly labeled sheets, the key assumptions set apart on a sheet named "Assumptions", and a sensitivity analysis covering WACC and terminal growth rate. Those three demands make up the Output Quality section of the example rubric for a Claude Managed Agents outcome (beta), the feature in which a grader checks an artifact against markdown criteria.